The day after an Owner at a rehabilitation center cleared a channel's stored conversations and memory, the IT team finds that Claude no longer answers there. An @-mention brings only a notice that Claude is disabled in the channel.

This is expected in Claude Tag, the Claude app that works in Slack channels. The center keeps Claude off by default on the **Slack** page, where **Respond in all channels** is turned off. Choosing **Remove this scope** on a channel's page also turns Claude off in that channel, because the channel then inherits the off setting from the **Slack** page.

To bring Claude back, set the channel up again on the **Channels** tab under **Claude's access** at `claude.ai/admin-settings/claude-tag`, then turn on its **Enable Claude Tag in this channel** switch. Only an Owner or a Claude Tag admin can change that switch.